**Checking an MCP SDK's server features with one server and one client**

Executing a "hello world" tool, fetching a prompt, a completion and a resource template, and receiving notifications were example checks for whether a Model Context Protocol (MCP) SDK covers server features. To run them, every SDK was to have its own Example Server modeled on the Everything Server, and a client carrying the test cases would be pointed at it. SEP-1730 (SDKs Tiering System, 2025-10-29) called that client the Conformance Test Client and made the pairing the basis of its simplified conformance tests.